A CSV export of an organization's members list is recorded in Claude's compliance activity feed. The entry is small, since it contains only the common fields `type`, `actor`, `id`, `created_at`, `organization_id` and `organization_uuid`. When paging through the results of `GET /v1/compliance/activities` in the Compliance API, you can recognize such an export by the `type` value `org_members_exported`.